**First step after a suspected session compromise in self-hosted Claude Code**

If a session on a Claude Code self-hosted runner looks compromised, hold off on shutting down its runner or revoking the environment secret. Begin by making sure that the suspect session can't be resumed by any runner. To do that, open the **Activity** tab, find the session's menu, and choose **Revoke token**. This order of operations applies to self-hosted environments, offered as a public beta to Team and Enterprise plans.